Omar is adding automatic resends for flaky connections to his multi-instance research chat. He asks whether one question could end up being researched twice.

It could. In the Chat SDK × Claude Managed Agents quickstart in anthropics/claude-quickstarts, the Chat SDK's message deduplication, which recognizes a repeated message ID, lives in `createMemoryState()` in `src/bot.ts`. That state is per-instance, so duplicate deliveries of the same message ID could each start a turn.

The shipped browser page sends messages through `useChat`, which sends each message once. The risk therefore matters when retries or a second chat surface are added, and Omar's resends are the first of those cases. The quickstart's fix is to use `createRedisState()` in place of `createMemoryState()`.